**Reporting the status of a slow MCP request**

Some requests take a long time to finish, and the client that issued one may want to know how far along it is. Version 2026-07-28 of the Model Context Protocol (MCP) lets the server report that status with notification messages about requests the client made. The messages travel from server to client and are optional. They are called progress notifications, and the mechanism is MCP's progress tracking.